# Comparison: How Claude's Web Search Default Applies Across Enterprise Cases

Web search, the feature through which Claude searches the web and reads linked pages, was the subject of a Claude changelog entry that Anthropic published on December 16, 2026. The entry treated new organizations, existing organizations and custom roles differently.

| Case | What Anthropic said | Timing |
|---|---|---|
| New Enterprise organization | Web search is on by default | Stated as current in the December 16, 2026 entry |
| Existing Enterprise organization that hasn't saved a setting | Web search would turn on | January 15, 2027 |
| Custom role that can use chat | Web search would be added to the role | January 15, 2027 |
| Organization with HIPAA or CMEK, or on a K-12 program | Not affected | Excluded from the changes above |

## Reading the table

A new Enterprise organization starts with web search on, unless it has HIPAA or CMEK or is on a K-12 program. An existing organization was instead given a date, along with an option: selecting "Keep disabled" in Organization settings > Capabilities before January 15, 2027 keeps web search off.

Custom roles follow the same calendar as existing organizations. The qualifying condition for a role is chat, since Anthropic said that web search would be added to those custom roles able to use it. Here too, organizations with HIPAA or CMEK and those on K-12 programs aren't affected.

## Where the control is

Claude's Capabilities settings list the Web search switch beneath the heading Data sources.